An investing discussion board hears two complaints at once. Members say borderline posts vanish without review, and moderators say their queue mixes obvious threats with mild cases.

Both stem from a yes-or-no filter. Content moderation with Claude does not have to be binary classification. A developer can instead create multiple risk levels, which makes it possible to adjust how aggressive the moderation is. For example, high-risk user queries can be blocked automatically, while users with many medium-risk queries are flagged for human review.

Anthropic's Python example `assess_risk_level` prompts Claude for a level of 0 (no risk), 1 (low), 2 (medium) or 3 (high). The board's own code then acts on the number:

```python
risk_level, violated_categories, explanation = assess_risk_level(comment, unsafe_categories)

if risk_level == 3:
    print("Block automatically")
elif risk_level == 2:
    print("Count toward human review of this user")
```